Token providers let an Anthropic SDK obtain GitHub's OIDC identity token without a file. In a GitHub Actions job that uses Workload Identity Federation (WIF) for the Claude API, you pass the SDK a provider that calls `ACTIONS_ID_TOKEN_REQUEST_URL` directly, in place of the path in `ANTHROPIC_IDENTITY_TOKEN_FILE`. It replaces the work of keeping that file current. Java is the exception: the option is not available there.